The output of rfq-to-quote, the end-to-end quoting skill in the Claude for Manufacturing plugin, comes in a fixed order: the intake form; the open questions as sendable text; the provisional recommendation with what would change it; the geometry estimate for each line, or the reason there is none; the customer-facing quote; the internal cost-basis sheet; and the list of assumptions and exclusions. The internal sheet contains an hours-basis table that gives, per operation, the rung, path, cutting-data basis, setup and run, range, variance and drivers.